# Webinar report scopes in the Zoom plugin's reference

`report:read:webinar` heads a group of five granular OAuth scopes that the Zoom plugin's `granular-scopes.md` assigns to webinar report endpoints. The plugin is partner-built, helps Claude plan, build and debug Zoom integrations, and lives in anthropics/knowledge-work-plugins. These scopes are listed only in suffixed form, with `:admin` or `:master` appended to the strings shown here.

```
report:read:webinar                    webinar detail reports
report:read:list_webinar_participants  webinar participant reports
report:read:list_webinar_polls         webinar poll reports
report:read:webinar_qna                webinar Q&A report
report:read:webinar_survey             webinar survey report
```